The calendar can move a security control's result even when the configuration is frozen. If an organization leaves every setting alone for a week and an end date falls within that week, the results read at the start and at the finish might differ. A developer tracing such a difference should count a passed end date among the possible causes. This applies to the Compliance API's Security posture endpoint, which evaluates all controls at the moment it is called.